`.github/scripts/check_workflow_hardening.py` holds the exemption tables for workflow protections in the anthropics/claude-agent-sdk-python repository. A job that cannot meet the firewall-runner protection or the auto-permission-mode protection is added to the matching table along with its reason. A job listed in `EXEMPT_FROM_AUTO_MODE` must set no permission mode at all. The repository's CLAUDE.md states: "Do not skip or weaken the check."